**Taking a user out of an RBAC group**

Dropping one user from a role-based access control (RBAC) group needs two IDs, because the request is DELETE /v1/organizations/rbac_groups/{rbac_group_id}/members/{user_id}. The response is a `BetaDeletedRBACGroupMember`. In the Anthropic Python SDK, the user's ID is the positional argument and the group's ID is keyword-only, whereas listing and adding members both start with `rbac_group_id`. The beta method that does the removal is `remove(user_id, *, rbac_group_id)` on `client.beta.organization.rbac_groups.members`.

```python
# client: an SDK client; params: request parameters
members = client.beta.organization.rbac_groups.members
members.add(rbac_group_id, **params)                  # group ID first
members.remove(user_id, rbac_group_id=rbac_group_id)  # user ID first
```